`ffplay` and `ffmpeg` are the command-line tools that the Zoom plugin's Raw Recording guide uses on raw YUV video captured from the Zoom SDK. The first plays the file and the second converts it to MP4 with the `libx264` encoder:

```bash
ffplay -video_size 640x360 -pixel_format yuv420p -f rawvideo video.yuv

ffmpeg -video_size 640x360 -pixel_format yuv420p -f rawvideo -i video.yuv -c:v libx264 output.mp4
```

The `640x360` value is an example, and the guide says to adjust the dimensions to match the actual output.